**Q: Our team standardized on ArkType. I thought the tool helpers in Anthropic's TypeScript SDK were Zod-only, so do we have to switch?**

You don't. The Anthropic TypeScript SDK includes the beta helper `betaStandardSchemaTool`, which defines a tool's input schema with any library that implements Standard Schema, an interface shared by schema libraries such as Valibot, ArkType, Zod and Effect Schema.

```ts
import { betaStandardSchemaTool } from '@anthropic-ai/sdk/helpers/beta/standard-schema';
```

Call it with `name`, `inputSchema`, `description` and `run`, where `inputSchema` is the schema from your library. Check one thing first: if your schema doesn't implement `~standard.jsonSchema`, pass the `jsonSchema` option too. The SDK's `betaStandardSchemaOutputFormat` helper follows the same rule.